**Allowing a version that only has a warning**

A script compares a plugin version's scan result before and after someone allows that version in claude.ai, and it finds no difference. This is expected when the scan read `warn` to begin with. Allowing can alter the reported result of a failed scan, but a version with a `warn` assessment keeps the same result. The Claude Enterprise Plugins API returns an unchanged `content_scan` in that case.